**Question:** Retention deleted my SSH Code session in Claude Desktop. Any way to get the conversation back?

**Answer:** Possibly, though not by restoring the deleted session itself. Claude Desktop on third-party (3P) leaves Claude Code's own transcripts on the SSH host or in the WSL distribution when it deletes such a session. Where resuming a saved session is available, you can start a new session from a transcript that is still on the host, and the app copies that conversation back onto your device. It all depends on the transcript surviving: if the host or the WSL distribution no longer has it, for example because it was given an age limit, the conversation is gone.